Phone number plan information in the Zoom Number Management API comes from a GET request to `/number_management/plan`, under the base URL `https://api.zoom.us/v2`:

```
GET https://api.zoom.us/v2/number_management/plan
```

The Zoom plugin for Claude gives its operation ID as `Listphonenumberplaninformation`. No other operation shares its group, because it is the only one under the Phone Plan tag.